`Classification` is an example Pydantic model that serves as a schema for structured outputs, the Claude API feature that makes Claude's reply follow a JSON schema. It declares four fields for classifying customer feedback: `category` and `sentiment` are strings, `confidence` is a float, and `tags` is a list of strings. Passed as `output_format` to `client.messages.parse()` in the Python SDK, it gets all four values from one request.

```python
from pydantic import BaseModel

class Classification(BaseModel):
    category: str
    confidence: float
    tags: list[str]
    sentiment: str
```